Why did a request with backup models listed still fail with an overload error? Being overloaded or rate limited is not the condition that moves a Claude API request to another model. That condition is a refusal issued by a safety classifier, and it is the only one. The feature involved is server-side fallback, a beta configured through the `fallbacks` field, and it leaves the retrying of rate limit and overload errors to the developer's own code.